Code that reads `path` from every memory request will find nothing there for this one:

```json
{
  "command": "rename",
  "old_path": "/memories/inbox/lead.txt",
  "new_path": "/memories/clients/lead.txt"
}
```

A move or a name change involves two locations, so `rename` supplies `old_path` and `new_path`. The other write commands do include `path`. Full file content arrives in `file_text` for `create`. Search and replacement text arrive in `old_str` and the optional `new_str` for `str_replace`. A position and its text arrive in `insert_line` and `insert_text` for `insert`, while `delete` needs nothing further. These are the input fields of the client-side Claude API memory tool.